**Q: I ran a list call against Infor M3 and got "Record does not exist" back. I assume data-consolidate counts that as a failed pull?**

That assumption is mistaken. The data-consolidate skill in the Claude for Manufacturing plugin reads Infor M3 as one of its two supported ERPs (the other is Oracle NetSuite) and joins that data with the plant's exports. According to the skill, an M3 list call that returns "Record does not exist" is an empty result. Claude is told to report it as empty and not to describe it as a failed data pull.